A phase that seems stuck open in your records after a session was archived hasn't broken any guarantee. Claude Managed Agents (beta) doesn't stream the closing events of a dynamic workflow run once the session is archived, so they have to be fetched by listing the session's events. The API's promise is that each phase that starts also ends, and that one left open at the run's end is closed before `workflow_run.status_ended`. The event that closes it is `workflow_run.phase_ended`.